How often a developer accepts the edits that Claude Code proposes can be expressed as one ratio per person. The numerator is `sum(claude_code.code_edit_tool.decision{decision="accept"})` and the denominator is `count(claude_code.code_edit_tool.decision)`, each taken `by (developerId)`. The result is the tool acceptance rate, stored as `acceptanceRates` in the pseudocode of "A quickstart to measuring the return on your Claude Code investment", Kashyap Coimbatore Murali's guide in Anthropic's claude-code-monitoring-guide repository.